**Getting more than 20 workspaces per page from a telemetry destination**

Twenty entries per page is the default when a Claude API client reads a telemetry destination's workspace list with `GET /v1/organizations/telemetry_destinations/{destination_id}/workspaces`. A client can ask for as few as 1 entry or as many as 1,000 in a single page. The setting that controls this page size on List Telemetry Destination Workspaces is the optional numeric query parameter `limit`.